**Q: Hi! I updated Claude Desktop at work and I'm a bit lost. The Cowork page in Settings is missing, I can't find my Global instructions, and the Quick task button has vanished. Where is everything?**

Some of it moved and some of it was removed. Claude Desktop v19.9903.0 (2026-12-10) made these changes for third-party (3P) deployments:

- The Cowork page was removed from Settings, and its settings moved under Desktop app.
- Global instructions moved to Your Claude.
- The Quick task button, the "Open as quick task" option, and its keyboard shortcut were removed.

Look under Desktop app for the former Cowork settings and in Your Claude for your Global instructions. The quick task controls were taken out rather than relocated.